After a wrist injury, a care coordinator types slowly and would rather speak her instructions to Claude and hear the replies. Her work involves patient details, so she checks before trying it.

The speech features suit her. Her employer's Claude Enterprise organization has the HIPAA configuration applied, an organization setting that brings Claude Code (local mode) and Cowork (local mode) under its Business Associate Agreement (BAA) with Anthropic. Local mode means a session on her own computer: Claude Code in the terminal or the Code tab of Claude Desktop, or Cowork in Claude Desktop.

In those sessions, voice dictation, transcription, voice mode, and read-aloud are available and covered under the BAA, so she can use them with protected health information (PHI). In Cowork or the Code tab, they become available once an Owner turns on that product.